Pulling files, synthesizing, and creating workflows are the three kinds of task that one Advantage Solutions executive sends to a particular Anthropic tool. For anything of that kind, said Chief AI Officer Bethany Miles in Anthropic's case study on Advantage, "that's where I use Claude Cowork." Cowork gives Claude access to a user's local files and lets it complete tasks autonomously.